A new member of a Claude Team or Enterprise organization who lands on the lowest seat tier may have got it because of the way they joined. People arriving through a link that an admin shared receive the lowest tier that is available, and they fall back to a standard seat when none is available. That is the seat behavior of joining by invite link.